A retired engineer setting up a new laptop would rather state his data-sharing preference in the browser than hunt through site menus. He reads anthropic.com now and then and chats on claude.ai, and he asks whether Anthropic offers a browser-based route.

It does. Enabling global privacy controls in the browser is one of three ways to control how and when personal data is shared or used on Anthropic websites. The other two are links on the sites themselves: "Terms and policies > Privacy choices" in the footer of anthropic.com, and "Settings > Help > Your privacy choices" in the overflow menu of claude.ai.

He turns on global privacy controls in his browser. Anthropic's Necessary cookies, used for basics such as authentication, site preferences and security, still cannot be refused.